A treasury accountant at a multi-chain startup is unsure whether realized profits and losses should pool in one place or be split, and whether network costs on each blockchain deserve separate lines.

These choices are put to the user in Step 4 of `tres-erp-rule-suggestions`, a skill in the TRES Finance plugin for Claude Code that builds ERP accounting rules. The gain/loss options depend on the organization's cost basis mode:

- In **by_asset** mode, where inventory is tracked per asset across the organization, gain/loss can be global or per asset group, and Claude asks which.
- In **by_wallet** mode, where inventory is tracked per wallet, gain/loss can be per wallet or per wallet group, and Claude asks which.

For fees, Claude asks whether there should be one generic fee account or one per chain. The accountant gives these answers before any rules are proposed.